Some horoscope blurbs from an astrology app come out strangely terse. The developer wants one Claude client to report to a monitoring setup of its own and to record content too, but isn't sure whether both wishes fit in one constructor call or where each goes.

Both fit in the `open_telemetry` option of the Anthropic Python client. The `tracer_provider` key names a specific OpenTelemetry tracer provider, the object that handles the client's spans (records of operations). Content recording is switched on with `content_mode`:

```python
from anthropic import Anthropic

client = Anthropic(
    open_telemetry={"tracer_provider": provider, "traces": {"content_mode": "content"}}
)
```

The two keys sit at different depths. `tracer_provider` is at the top level of the dict, whereas `content_mode` is nested under `traces` and does not go at the top level. In this code, `provider` is a `TracerProvider()` from `opentelemetry.sdk.trace` created earlier.